Hana's Node service feeds a series of messages to one long-running agent session. She knew the session survives hitting its turn limit, so she added no error handling. One day the final reply ran into the limit, the loop threw, and her cleanup code never ran.

The TypeScript Claude Agent SDK has a specific rule for streaming input, where the prompt is a stream of messages. The session does stay alive past a cap result, but the loop throws when the last response ends in an error result such as `error_max_turns`, the subtype produced by the `maxTurns` cap. A try block lets her code continue past it. Here `session` is the object that `query()` returned:

```typescript
try {
  for await (const message of session) {
    if (message.type === "result") {
      console.log(message.subtype);
    }
  }
} catch (error) {
  console.error(error);
}
```